**Adding a claude.ai connector without starting in the browser**

A connector is an MCP server attached to a claude.ai account. To begin adding a remote one from a terminal, give Claude Code a name of your choosing and the server's `https://` URL, using the `--web` flag of `claude mcp add`:

```bash
claude mcp add --web <name> <url>
```

For Notion, the name could be `notion` and the URL is `https://mcp.notion.com/mcp`. Wrap the URL in quotes whenever it has a `?` or an `&`, so the shell passes all of it. You must be logged in to claude.ai, on v2.1.330+ (Pro, Max, Ultra) or v2.1.332+ (Team, Enterprise).